Turning on data sharing has a direct consequence on Claude Models on Google Cloud (Google managed): Anthropic gains access to your prompts to Claude Opus 5.6 and to the model's responses. The setting is how a project meets the 30-day retention requirement for that model. If you need zero data retention, keep data sharing off and get in touch with your Google Cloud or Anthropic account team.